**Tunnel ID and tunnel domain**

The tunnel ID (`tnl_...`) and the tunnel domain (for example `abcd1234.tunnel.anthropic.com`) are the identifiers that both deploy paths for MCP tunnels on Claude Platform (research preview) need. Each is shown on the tunnel detail page in the Claude Console. The domain has two uses: it is the `tunnel_domain` value of the proxy in your tunnel stack, and it goes in the server certificate's SAN (subject alternative name).